The Porkbun MCP server, available as a plugin in the Claude marketplace, gives an AI assistant control over domain operations at Porkbun. The assistant can register, renew and transfer domains. It can manage DNS and DNSSEC records and retrieve SSL bundles. It can also configure nameservers, glue records, URL forwarding and domain contacts.